Anyone who wants development skills for building on the Shopify platform can find a set of 18 packaged as one plugin in the claude.com plugin marketplace. The plugin comes from Shopify, the same company whose platform the skills target. Its name in the marketplace listing is Shopify AI Toolkit.